If a round of a Claude cost search swaps the model and edits the prompt together, a lower bill or a lower score cannot be traced to either change. Attribution requires that only a single axis differ in each round, with an unchanged configuration serving as the comparison. A model swap, an effort cut and a prompt edit therefore each get their own round. This discipline is known as one lever per round, frozen arm.